Overnight, two sign-in setups at a florist network stopped working. For the bouquet-description service, the identity provider's public keys had been pasted into the issuer configuration, and the provider has since rotated them. For the delivery-note service, Anthropic fetches the keys from a URL, and a firewall change blocked it.

Workload Identity Federation (WIF) on Claude Platform verifies each JWT against the issuer's JSON Web Key Set (JWKS). A failed JWKS fetch, a stale JWKS, or a JWT signed with a key that is not in the JWKS all end the exchange with `401 authentication_error`. The remedy follows the issuer's JWKS mode. The first service uses `inline` mode, so update the issuer with the rotated keys. The second fetches its keys, and for both `discovery` and `explicit_url` modes, confirm that the JWKS endpoint is reachable on port 443.